**Briefing: where independence appears in the clinical trial protocol template**

The template shipped with the clinical-trial-protocol skill in Anthropic's anthropics/healthcare repository addresses independence both in its conflict-of-interest wording and in its definitions of safety groups.

**People working on the trial.** The customizable example text for the Conflict of Interest Policy treats freedom from actual or perceived influence as critical and names the pharmaceutical industry as one possible influence. Under that wording, actual conflicts are disclosed and managed for anyone involved in design, conduct, analysis, publication or any other aspect of the trial. People with perceived conflicts are required to have them managed in a manner suited to their participation in the trial's design and conduct.

**Who runs disclosure.** In the same example, study leadership acts together with the specified NIH Institute or Center. They have set policies and procedures under which all study group members disclose all conflicts of interest, and they will set up a mechanism for managing every reported duality of interest.

**Safety Monitoring Committee (SMC).** This small expert group reviews data from one particular study, and at least two of its members are independent of the protocol. Independent investigators and biostatisticians should generally be included. Its main job is monitoring participant safety, using study-specific data along with background on the disease, intervention and target population.

**Data and Safety Monitoring Board (DSMB).** The template defines this as an independent expert group advising the study investigators and the funding NIH Institutes or Centers. It periodically evaluates accumulated data for participant safety, study conduct, progress and, when appropriate, efficacy. It also makes recommendations on continuation, modification or termination of the trial.